**Questions and answers: a developer sentiment agent on Claude Managed Agents**

*What is the agent built on?*
It runs on Claude Managed Agents, a suite of composable APIs for building and deploying cloud-hosted agents at scale. Jess Yan, the product's manager, described the agent in "Product development in the agentic era," written while Managed Agents was in beta.

*What does it do?*
The agent scans a specific list of domains for the latest developer feedback and reports back on common themes. For this it has the pre-built web search tool and guidance on focus areas.

*How does it cope with the amount of material?*
There is a great deal of content to analyze, so the agent fans research out to multiple agents working in parallel. It waits for their results and then synthesizes the findings.

*How does Yan create agents like this one?*
She loads the Managed Agents skill in Claude Code and outlines a quick sketch of what she wants. According to her, the build that follows in Claude Code comes with explanations of its integration steps, so changing direction partway is easy.

*Does she have to stay and watch a run?*
No. Because Managed Agents sessions run in the cloud, Yan says she can walk away and come back to finished work.

*Why not handle such work with a fixed process?*
Yan observes that some processes could never scale because every launch has its own quirks, and she says Managed Agents now makes those processes easy to automate.